Anthropic won't notify your server by webhook when it opens or ends a restriction or ban on a Claude Platform user profile. Your own scheduled job has to list profiles and look for differences from last time. A profile missing from a list filtered to restricted and banned ones has two possible explanations: it was deleted, or it shows no open action. The fields to compare are `enforcement_status` and `enforcement_actions`, which Claude Platform on AWS doesn't always fill with actions.